A header named `Mcp-Param-Method` on an MCP (Model Context Protocol) request is a custom header that carries a tool parameter, and it is distinct from the standard `Mcp-Method` header of the Streamable HTTP transport. It results from a tool property annotated with `"x-mcp-header": "Method"`. Choosing a custom name that matches a standard header name is permitted by the conformance tests of SEP-2243, the header standardization proposal created on 2026-02-04. That proposal is Final and does not include subsequent protocol changes.